**Q: Will prompts that trip a safety check just vanish from my Claude batch output? I want to reconcile counts: 500 survey comments in, how many rows out?**

Expect 500. Claude batch processing runs many Messages API requests asynchronously and returns one result for each, and that includes requests a safety classifier declined. A declined comment doesn't drop out of the output. It comes back as `succeeded`, with the stop reason `refusal` on its message.

Matching counts therefore don't show that every comment was answered. After the batch ends, look at each result's stop reason as well as its type, and use `custom_id` to match a result to the comment you sent. Batches have no server-side fallback, so sending refused comments to another model is up to you.